Risk level, source type, assignee and keyword are the four criteria available for narrowing down threats and security issues from a Defense.com portal while working in Claude. Someone might look only at the items assigned to one colleague, for example, or only at those matching a particular word. This filtering comes from Defense.com Threat Analysis, a plugin in the Claude marketplace that connects Claude to the portal.